Volunteers maintain a pet adoption chatbot in their spare time. Their backlog includes "collect multiple tool requests," "match answers to requests," and "fix message layout," because `claude-sonnet-5-5` can ask for shelter hours and available animals in one Claude API response.

The SDK Tool Runner covers those tickets. It handles responses with multiple tool calls, known as parallel tool use, and formats the results, so the team does not write that handling. It is the recommended option for most applications.

Manual handling is the choice when the code needs direct control over how calls run, such as custom batching, ordering, or error handling. If the volunteers later need that control for placing holds on animals, they would run the `tool_use` blocks themselves. They would then return one `tool_result` per call in a single user message, before any text content.